To check a single skill directory for stale or contradictory instructions in Claude Code, give the audit command its path, as in `/doctor prompt-audit .claude/skills/deploy`; a single file's path works too. Leave the path off and the check spans much more: every rule, skill, command, subagent and output style under `.claude/` and `~/.claude/`, together with your CLAUDE.md, CLAUDE.local.md and AGENTS.md files. That wide sweep is the default behavior of `/doctor prompt-audit`, which needs Claude Code v2.1.283 or later.